The planted-instruction check in Claude Desktop 20.12914.0 or later on third-party (3P) runs before Claude saves a memory note in the Claude tab, using a Claude model on the organization's inference provider to look for instructions such as ones from a web page. Its scope has three gaps. It doesn't cover notes that users type themselves, it doesn't cover imported notes, and it doesn't cover the memory of Code sessions.